**The last screen of the connector submission says some of my answers are very short. Is that just a private hint for me?**

It isn't private. Review and submit, the final step of the Claude Connectors Directory developer portal, shows everything you've entered so you can check it once more. Quality warnings, such as very short answers, appear on this screen, and they are shared with the review team alongside your submission.

To fill out a thin answer, go back to the step it came from. The portal saves progress automatically in your browser, so within a browser session you can revisit earlier steps without losing work.